**I'm new to Facebook ads and only have a few sentences about what I want to promote. Can Meta Ads Skills by PaidSync.ai turn that into an actual campaign plan?**

That is the job of `meta-campaign-build`, one of the skills in the Meta Ads Skills by PaidSync.ai plugin on the Claude marketplace. Starting from a short brief, it plans a complete Meta (Facebook and Instagram) campaign. The plan covers the objective, the optimisation event, the budget and bid strategy, ad sets with their audiences and placements, and ads with copy. PaidSync.ai's listing says that the plugin's skills ask for your approval before any change.